**Q: Need the complete advisor tool model list for Claude Models on Google Cloud (Anthropic managed). All families, please.**

Eighteen models are supported there, all through the Messages API and all in beta:

- **Fable:** Claude Fable 5.2, Claude Fable 5.1, Claude Fable 5
- **Mythos:** Claude Mythos 5.2, Claude Mythos 5.1, Claude Mythos 5
- **Opus:** Claude Opus 5.6, Claude Opus 5.5, Claude Opus 5, Claude Opus 4.8, Claude Opus 4.7, Claude Opus 4.6
- **Sonnet:** Claude Sonnet 5.6, Claude Sonnet 5.5, Claude Sonnet 5, Claude Sonnet 4.6
- **Haiku:** Claude Haiku 5.5, Claude Haiku 4.5

The advisor tool pairs a lower-cost executor model with a stronger advisor model that supplies a plan or course correction during generation.